**We use Claude on Google Cloud and on Bedrock. Who do we talk to for Enterprise Frontier Safeguards access on each?**

The contact depends on the platform. For Claude Models on Google Cloud (Google managed), access to Enterprise Frontier Safeguards (EFS) comes through your Anthropic account team. For Amazon Bedrock, it comes through AWS.

EFS is the beta offering that provides Zero Data Retention (ZDR) to eligible organizations using Claude's most capable models. A team running on both clouds therefore has two routes to follow, one with Anthropic and one with AWS. With a Business Associate Agreement (BAA) with Anthropic, EFS is not currently available on either of these platforms.